A science standard must reach the lesson file word for word under Anthropic's `k12-lesson-plan-creation` skill, found in the GitHub repository anthropics/k12-teacher-skills. The standard in question is the Performance Expectation, identified by a code such as `MS-LS2-3`. Claude records it verbatim in `lesson.json` using two fields, `shared.standard_code` and `shared.standard_text`. To mark the discipline, the value `"Science"` goes in a third field, `shared.subject`.